# Worked Example: Reading a Current Utilization Table from /capacity-plan

The capacity-plan skill in the Operations plugin of Anthropic's knowledge-work-plugins repository opens its output with a Current Utilization table. Each row is a person or role, with capacity, allocated hours and available hours per week, plus a utilization percentage. The figures below describe a hypothetical three-person team.

```markdown
### Current Utilization
| Person/Role | Capacity | Allocated | Available | Utilization |
|---|---|---|---|---|
| Specialist | 40 | 36 | 4 | 90% |
| Manager | 40 | 26 | 14 | 65% |
| Support | 40 | 30 | 10 | 75% |
```

The Capacity Summary that follows totals the hours. For this team, total capacity is 120 hours per week, 92 are allocated and 28 are available. Its last line counts people overallocated above 100%, which here is zero.

Comparing each row with the skill's targets tells more than that count does. Individual contributors and specialists are targeted at 75-80% to leave room for reactive work and growth, so the specialist at 90% is over. Managers are targeted at 60-70% because of management overhead, meetings and 1:1s, so the manager at 65% is in range. On-call and support roles are targeted at 50-60% because interrupt-driven work is unpredictable, so 75% is too high.

Connected tools sharpen these numbers. If a calendar is connected, the skill directs Claude to factor in PTO, holidays and recurring meetings and compute each person's actual available hours. If a project tracker is connected, Claude is told to pull workload and ticket assignments automatically and show upcoming sprint or quarter commitments per person.